**A colleague told me the PostHog plugin's slash commands go beyond flags and experiments, with some for dashboards and surveys too. Is that correct?**

Your colleague is right. Among the 12 slash commands in the PostHog plugin for Claude Code, `/posthog:dashboards` is for dashboard administration and `/posthog:surveys` is for user surveys. A third, `/posthog:llm-analytics`, covers AI usage tracking.

```
/posthog:dashboards
/posthog:surveys
/posthog:llm-analytics
```

These three belong to the same set as the commands you already had in mind, `/posthog:flags` for feature flag management and `/posthog:experiments` for A/B testing.